As open items in an international hiring project get closed, their status needs updating. In Anthropic's claude-for-legal employment-legal plugin, the command for this is `/employment-legal:expansion-update [country]`, with the country of the expansion filled in. Users learn of it from the last lines of their expansion plan, because the output template of the international-expansion skill ends with the instruction to run it.